A climbing gym's app suggests routes to members, and every request to Claude starts with the same short page of wall grades and house rules. The developer flagged that page for reuse, yet the bill looks the same as before and nothing was rejected.

Prompt caching on the Claude API stores the opening part of a prompt, called the prefix, up to a `cache_control` marker. A prefix only qualifies when it reaches a minimum length, and that minimum depends on the model, running from 512 tokens up to 4096. Below it, the marker is accepted and nothing is stored. The only sign is this value:

```
cache_creation_input_tokens: 0
```

To diagnose it, the developer counts the tokens before the marker and compares the total with the minimum for the model in use. A 900-token page clears a 512-token minimum and misses 1024, 2048 and 4096.